**Is `ant beta:worker` my fallback for self-hosting Managed Agents on Claude Models on Google Cloud (Anthropic managed)? I'd rather not write a polling loop.**

You will have to write one. Self-hosted environments are supported on Claude Models on Google Cloud (Anthropic managed), but none of the pre-built workers support that platform. That rules out `ant beta:worker` as well as the worker helpers in the Python, TypeScript and Go SDKs.

The worker is the process on your infrastructure that takes work from Anthropic's queue and executes tools. On this platform you build it yourself by calling the Environments Work endpoints directly. It authenticates with Google Cloud credentials, since Console-generated environment keys don't work there.